**`external_key_validation_failed`**

`external_key_validation_failed` is an HTTP 400 error code defined for the External Keys endpoints of the Claude API. It signals that the External Key failed Anthropic's validation and that the request was refused as a result. The error message gives the reason for the failure, if there is one, so a reason is not always present.

```
error_code: "external_key_validation_failed"
```